Protecting minors is a topic that Anthropic covers on the Claude Help Center from several angles. Developers have "Child safety guidance for developers". Organizations that serve young people have "Responsible Use of Anthropic's Models: Guidelines for Organizations Serving Minors". Age questions are handled in "Age assurance on Claude", and detection and reporting in "CSAM Detection and Reporting". These four articles belong to the Safeguards collection.